A ruleset counts as branch protection for Claude Code's Code Review only if it turns on one of two rules:

- **Restrict updates**
- **Require a pull request before merging**, with at least one required approval

The pull request rule carries an extra condition on branches other than the default: the ruleset must also dismiss approvals on a new push or require approval of the last push. Code Review uses this test when deciding which copy of `REVIEW.md`, the review-only instruction file, it reads.